**When Claude Code asks before using `.mcp.json` servers**

In an interactive session, Claude Code requests your approval before using a Model Context Protocol (MCP) server from a project's `.mcp.json` file, as a security measure. Three kinds of session have no way to present that request: `claude -p` runs, Agent SDK sessions, and cloud sessions outside a project's threads. There, project-scoped servers load with no question asked. If you approved or declined a server and want to clear those decisions, run `claude mcp reset-project-choices`.